Security Center, a Claude Enterprise feature that gathers security settings on one page, covers three areas: chat, Cowork, and Claude Code. Owners of the organization can review the settings for all three there, and so can members whom the Owners choose. A member gets in through a custom role that includes Security posture access.